A makerspace's developer is writing a help page for members who hack on its laser-cutter settings advisor. Members use Windows, macOS and Linux, and the page must say where a terminal sign-in to Claude ends up on disk and how to move it.

Anthropic's `ant` CLI stores profiles, the saved logins from `ant auth login`, under `ANTHROPIC_CONFIG_DIR`. Each profile has two files there: `configs/<profile>.json` for settings and `credentials/<profile>.json` for tokens. The default is `%APPDATA%\Anthropic` on Windows and `~/.config/anthropic/` on Linux and macOS. On Linux and macOS with `XDG_CONFIG_HOME` set, `ant` uses `$XDG_CONFIG_HOME/anthropic`.

```sh
export ANTHROPIC_CONFIG_DIR="<directory>"
ant auth login
ant auth status
```

The status output lists the `Config dir`. The help page should add that the Python, Java, Ruby and PHP SDKs read `~/.config/anthropic/` even when `XDG_CONFIG_HOME` is set.